**Code review: a cleanup script for a departing MCP tunnel cluster**

A colleague proposed this script for removing one Argo CD-managed install of a Claude Enterprise MCP tunnel while another cluster stays:

```bash
kubectl -n mcp-tunnel scale deployment/mcp-tunnel --replicas=0
helm uninstall mcp-tunnel -n mcp-tunnel
kubectl -n mcp-tunnel delete secret mcp-tunnel tunnel-connect
```

**Comment 1: the wait is missing.** After scaling, run `kubectl -n mcp-tunnel wait --for=delete pod --timeout=330s -l app.kubernetes.io/instance=mcp-tunnel,app.kubernetes.io/component=gateway`. On plain Helm, that command is chained to `helm uninstall mcp-tunnel -n mcp-tunnel` with `&&`. After a timeout, inspect `kubectl -n mcp-tunnel get pods` for a stuck pod before retrying.

**Comment 2: `helm uninstall` doesn't belong here.** Argo CD and `kubectl apply` installs leave it out. For Argo CD, disable automated sync first and delete the Application after the pods disappear. A `kubectl apply` install would delete the resources in its manifests at that point.

**Comment 3: the Secret names are assumed.** Run `kubectl -n mcp-tunnel get secrets` and name everything you find. Besides `mcp-tunnel` (the CA and server certificate that setup stored) and `tunnel-connect` (connect token), there may be `tunnel-setup` (setup token), `tunnel-ca` (your own certificate authority) and `tunnel-tls` (your own server certificate). Replacing a connect token or your own CA changes a name. Deletion also comes last, after token and CA revocation.

**Comment 4: nothing verifies the result.** Add `kubectl -n mcp-tunnel get pods,secrets`. Only renewal pods that stay on Argo CD may remain from this install. Clear a failed setup Job with:

```bash
kubectl delete job,sa,role,rolebinding,netpol -n mcp-tunnel \
  --field-selector metadata.name=mcp-tunnel-setup
```

If Argo CD leaves an object behind, remove its `argocd.argoproj.io/hook-finalizer` finalizer, for instance through `kubectl edit`.